**Q: I already have a `cases.json` from the build. How does modernize-verify compare old and new again?**

If `analysis/$system/equivalence/cases.json` exists (`$system` is the name of the system being modernized), the Code Modernization plugin's `modernize-verify` command first re-runs the new side. The file's `new.command` names the script when one was recorded. Then it runs:

```
python3 "${CLAUDE_PLUGIN_ROOT}/scripts/compare.py" analysis/$system/equivalence/cases.json --out analysis/$system/EQUIVALENCE.json
```

With several modules, each module keeps its own `cases.json` and `fresh-cases.json` in `analysis/$system/equivalence/<module>/`, and `compare.py` runs on each. The proof pack, the script-built record that gives each module its verdict, judges the cases files itself. The `--out` file therefore only feeds the report.